**Q: Enterprise-search plugin from Anthropic: one tool at a time, or all at once?**

A: All at once. The notes in the plugin's search skill give Claude this rule: "Always search multiple sources in parallel — never sequentially". A source is any connected tool, such as chat, email, cloud storage, a project tracker, a CRM or a knowledge base. The skill's instructions have Claude break the user's question into a targeted sub-query for each available source, run those sub-queries simultaneously, and not wait for one source before searching another. The skill is part of the anthropics/knowledge-work-plugins repository on GitHub.